Are default sync settings enough for your memory stores? For self-hosted Claude Managed Agents workers (beta), the answer points to a worker type. If the defaults suit you, the `ant` CLI worker will do, because it supports memory stores with those defaults. If you want to configure the sync, use one of the SDK workers, which exist for Python, TypeScript and Go.